The counter-notice gate in the takedown skill of Anthropic's claude-for-legal ip-legal plugin, a warning displayed before delivery, spells out two outcomes. If the original claimant files suit within 10–14 business days after the DMCA counter-notice, the content stays down pending the suit; the gate cites 17 U.S.C. §512(g)(2)(C) for this. If the claimant does not sue within that window, the host must restore the content within 14 business days of the counter-notice.